**Q: I pointed Anthropic's long-horizon coding agent demo at my own repo. About seven seconds later the issue was labeled as done and not a line of code existed. Nothing looked like it crashed. What happened?**

A: LEARNINGS.md in the archived repository anthropics/riv2025-long-horizon-coding-agent-demo names an unset `PROJECT_ROOT` environment variable as the root cause of sessions completing in ~7 seconds with no code. Without it, `claude_code.py` looked for prompts in the cloned target repo. When that repo had no `prompts/` committed, `SessionManager.get_project_prompts_dir()` raised `FileNotFoundError`, and `main()` returned immediately with exit code 0. The outer monitoring loop in `bedrock_entrypoint.py` detected the exited subprocess and called `release_github_issue()`, which led to the `agent-complete` label. A stale `agent_state.json` file can produce the same timing on re-runs.